A messaging administrator has a ticket saying Claude read an email that should have been off limits. He has the user's laptop and wants evidence from the logs.

The setting involved is the `sensitivityLabels` list of blocked Microsoft Purview sensitivity labels on Claude Desktop's local Microsoft 365 connector. Both logs he needs are in Claude Desktop's logs directory on the device.

1. In `main.log`, he looks for a line that names the list's field as he spelled it. That file says what is wrong when the list is misplaced or misspelled.
2. In the connector's log, `mcp-server-office365-builtin.log`, he finds the `mail_sensitivity_label_checked` line. For a file, the line is `read_sensitivity_labels_observed`.
3. He compares that line's `observedLabelIds` with the GUIDs he configured.

A mismatch points to Microsoft having reported no label, or a different label, for the item.